The Owner of a surveying company turns off app installs for the whole organization, then learns that a field technician's laptop, out of network range all week, still runs a Claude-built app.

In the beta for installing artifacts as apps on Claude Team and Enterprise plans, turning a setting off normally closes open apps and stops the programs they started. There are exceptions. A computer that's offline can keep its last organization setting, which explains the technician's laptop. A program that an app started can keep running if it separated itself from the app, or when the user selects another organization.

Restricting sign-in doesn't close the gap either. If sign-in is limited to listed organizations with `forceLoginOrgUUID`, an app that was installed before still opens. Installed apps and the permissions people gave also stay, and they work again if the Owner turns the setting back on.